**Q: Two graders, two numbers per test case in my Claude prompt eval. How do I get one score?**

A simple approach is to average them inside `run_test_case`, the function that handles a single test case. The model grader (`grade_by_model`) evaluates whether Claude's output follows the task, and its result holds a `"score"` entry. The code grader (`grade_syntax`) runs the syntax validator that matches the test case's format and returns 10 or 0. In Python:

```python
model_grade = grade_by_model(test_case, output)
model_score = model_grade["score"]
syntax_score = grade_syntax(output, test_case)

score = (model_score + syntax_score) / 2
```

The resulting `score` merges both graders with equal weight. You can adjust the weights if one side matters more for your use case.